**My manager expects Claude's computer use to beat our staff on speed and run with nobody checking. Realistic?**

Neither expectation is safe. On speed, computer use latency might be too slow compared with a person working the computer directly. Better candidates are jobs where time isn't critical, such as automated software testing or gathering background information, carried out in trusted environments.

On supervision, Claude's computer use actions and logs should always be carefully reviewed and verified. Tasks that require perfect precision, or that involve sensitive user information, must not be given to Claude without human oversight. Build that review into the plan from the start.